**Who was listed for the Tsukumo Labs talk at Code with Claude, and in what language?**

Hitoshi Tsuyuki and Sumiki Hori, both of Tsukumo Labs Inc., were the speakers named on the Code with Claude agenda. Their session was titled "The last mile is the spec". The agenda placed it on the Founder stage from 13:15 to 13:45 and marked it as presented in Japanese. Its description covered how the company turns opt-in desktop traces into reviewed specs that run as Claude-powered agents, drawing on six months of enterprise AI work in Japan.